**Q: My Python service forwards Claude's streaming events straight to a browser and never looks at the finished reply. Is there something leaner than `client.messages.stream()`?**

Yes. The Anthropic Python SDK has a second way to stream: call `client.messages.create(..., stream=True)`. It returns an iterable of the events in the stream and uses less memory than the `client.messages.stream()` helper. The most notable difference is that it doesn't accumulate a final message object for you, which suits a service that only relays events. If you later need the assembled `Message`, `client.messages.stream()` is the option that builds it.

```python
from anthropic import Anthropic

client = Anthropic()

events = client.messages.create(
    max_tokens=1024,
    messages=[{"role": "user", "content": "Say hello there!"}],
    model="claude-sonnet-5-6",
    stream=True,
)
for event in events:
    print(event.type)
```